A developer using Linked billing (beta) on the Claude API can charge part of a linked customer's usage to that customer's Claude organization and cover the remainder, because the payer is chosen per request. To pay for a call itself, the developer either leaves the payer field out of the body or sends this fragment:

```json
{
  "billing_policy": { "bill_to": "self" }
}
```

Changing `self` to `user_profile` moves the charge to the customer. The field behind this choice is `billing_policy`, and sending it requires the `user-profiles-billing-2026-10-01` beta header.